**Migrating from Claude Opus 5 to Claude Fable 5.1 mid-conversation**

Migration of a live conversation from Claude Opus 5 to Claude Fable 5.1 asks nothing of the client: the existing `thinking` blocks are kept and read. Those older blocks hold no conversation record, the data that Claude Fable 5.1 would compare with the current history to detect an edit. Changing something ahead of a Claude Opus 5 block consequently leaves that block valid. Breakage becomes possible only on the turns that Claude Fable 5.1 produces after the switch.